**A routine that only a person should start**

Beatriz wrote a Claude Code routine that publishes her newsletter. She wants to trigger it herself and never have Claude decide to. Her first attempt added `user-invocable: false`, which had the opposite effect: she could no longer run it, and Claude still could.

By default, Claude can invoke any skill (a `SKILL.md` file of instructions) that doesn't set `disable-model-invocation: true`. That is the field Beatriz needs. It removes the skill from Claude's context entirely and keeps Claude from invoking it through the Skill tool.

```yaml
---
name: publish-newsletter
description: Publish this week's newsletter
disable-model-invocation: true
---
```

She should delete `user-invocable: false`, since that field stops the user from invoking a skill and leaves Claude able to.